**`BatchSpanProcessor`, `content_mode`, and destinations in production**

`BatchSpanProcessor` is the OpenTelemetry span processor recommended for exporting Claude SDK spans in production, sending them through an OpenTelemetry Collector, the vendor-neutral proxy between your services and a backend. The SDK's `content_mode` setting should stay on `metadata_only` until your data policy says otherwise. For the Claude API's own spans, register one Console telemetry destination (an OTLP endpoint plus headers) per backend. SDK and API spans are in beta, and destinations apply to the Claude API only.

```python
BatchSpanProcessor(OTLPSpanExporter())
```